Why did one 5xx response fail at once when others were tried again? The on-call engineer for a Go car-insurance quote explainer finds the cause in the response dump, which contains the header `x-should-retry: false`.

For most methods in the Anthropic Go SDK, such as `client.Messages.New()`, that header outranks the HTTP status. When a Claude API response includes `x-should-retry` with `true` or `false`, the SDK obeys it in deciding whether to retry. Without the header, statuses 408, 409, 429 and 5xx are retried, up to two times by default.

Some create methods, such as `client.Beta.Agents.New()`, follow narrower rules. They retry only on a 429 or when the SDK can't connect, and they return any other error immediately, even with `x-should-retry: true`. The resource might exist already, so check before calling again.